Rewording a question, removing a field or adding a new one are all changes to an existing Jotform form, and so are adjustments to its conditions, design, settings or notifications. A user working in Claude can also have such changes made from an uploaded file. Within the Form Creator plugin listed in the Claude marketplace, these requests belong to the skill named edit-form.